Kwame spends his days in quality assurance, and he has just patched a bug in the Computer Use Demo, the Claude Quickstarts project that gives Claude an environment and tools to control a desktop computer. He wrote a new automated check and also tried the fix by hand. Where should he report that?

The pull request template of anthropics/claude-quickstarts, `.github/pull_request_template.md`, has a Testing section for it:

```markdown
## Testing
<!-- Describe the testing you've done -->
- [ ] Added/updated unit tests
- [ ] Tested manually
- [ ] Verified in development environment
```

A comment at the top asks contributors to describe their testing, so Kwame writes a few sentences on what he ran. He then ticks "Added/updated unit tests" and "Tested manually". The third box, "Verified in development environment", applies if he also confirmed the fix there.